**If I run a brand name through the `ip-legal` plugin's clearance command, am I right that I still won't have a final yes or no?**

That's right: the result is not a go/no-go decision. In the IP Counsel Plugin (`ip-legal`) from Anthropic's claude-for-legal repository, the clearance skill performs a knockout search and a first-pass likelihood-of-confusion review of a proposed mark. You pass the mark in quotes:

```
/ip-legal:clearance "APEXLEAF"
```

Three things come back: a list of knockout hits, an analysis of the likelihood-of-confusion factors, and flags for attorney review. An attorney still signs off on whether the mark can be used.